A backend developer making his first contribution to the anthropic-sdk-csharp repository, Anthropic's official C# SDK, opens an existing generated test to copy its structure. It inherits from a base class, and he wonders whether his own test should do the same.

It should not. `TestBase` is the base class for the generated tests, and the repository's CLAUDE.md guide says hand-written tests are plain xunit classes that don't inherit it. They follow the arrange / act / assert pattern: set up the inputs, run the code, then check the result. He can leave out the `using Xunit;` line, because `Xunit` is a global using. When his test awaits an async SDK call, he passes the test's cancellation token:

```csharp
TestContext.Current.CancellationToken
```